Students using a chemistry homework helper occasionally get no answer: on `claude-fable-5-2`, safety classifiers may decline a request, returning HTTP 200 with `stop_reason: "refusal"`. The developer wants another model to take over.

Refusal fallbacks on the Claude API re-run a declined request on a fallback model within the same call. They are a beta feature, so the raw HTTP request requires the `anthropic-beta` header, whose value is the IDs of the beta features in use:

```bash
curl https://api.anthropic.com/v1/messages \
  -H "Content-Type: application/json" \
  -H "x-api-key: $ANTHROPIC_API_KEY" \
  -H "anthropic-version: 2026-10-21" \
  -H "anthropic-beta: server-side-fallback-2026-07-01" \
  -d '{"model":"claude-fable-5-2","max_tokens":16000,"fallbacks":[{"model":"claude-opus-4-8"}],"messages":[{"role":"user","content":"Explain exothermic reactions."}]}'
```

This array form of `fallbacks` also accepts `server-side-fallback-2026-06-01`; any other `server-side-fallback-*` value returns a 400. The fallback model can itself refuse. The Batches API rejects `fallbacks`, which is unavailable on Amazon Bedrock, Vertex AI and Microsoft Foundry and is not listed for Claude Platform on AWS.